**What falls under "powerful tools"**

Powerful tools on Claude Managed Agents (beta) are `bash`, `write`, `edit`, `web_fetch`, `web_search`, MCP tools and custom tools that write or send data, and every tool that uses a credential. They matter because text written outside your team can tell an agent to call one it holds. Review an agent's tools and credentials any time it reads such text. The sources include webpages, search results, support tickets, emails, uploads and repository files. End-user messages you relay, MCP server results and custom tool results carrying outside text belong on the same list.